**Q: I'd love for people using my MCP server to search a long list and see a chart right in the conversation. I looked at elicitation, but a flat form feels too limited. Is there anything richer?**

MCP apps cover this. They extend a Model Context Protocol (MCP) server with interactive UI widgets rendered inline in chat, such as forms, searchable pickers, charts and live dashboards. Elicitation collects structured input but has flat-form constraints. If you are building with the `mcp-server-dev` plugin, the entry skill `build-mcp-server` hands off to the `build-mcp-app` skill when those constraints don't fit, and `build-mcp-app` adds the widgets.